Per-call values on a message thread (beta) in the Anthropic Python SDK are arguments given to one call rather than set on the thread from `client.beta.messages.thread(...)`. They have to be passed again in four situations: after any failed call, after a stream that ended early, when you pass a resumption token, and when you disable `resumption`.